**Q: I've been reading how the Claude Security plugin for Claude Code builds its report. If the researchers rated a bug higher than the verifiers did, I assume whoever writes the report can put the higher rating back?**

No. The plugin's report spec treats the severity in `findings.json` as final. Researcher agents report candidate findings, and a verification panel then votes on them. Where the panel's confirming voters rated a finding lower than its researchers did, the workflow has already lowered the severity before the report is written. The field `coverage.severityLowered` names every such finding and gives both ratings. The writer of `CLAUDE-SECURITY-RESULTS.md` is told to mention the downgrade in that finding's **Verification.** line and not to restore the severity that the researchers originally reported.